**`external_key_id` in Create Workspace**

`external_key_id` is an optional parameter of the Claude API's beta Create Workspace endpoint (`POST /v1/organizations/workspaces`). It holds the ID of a customer-managed encryption key (CMEK) configuration, which is created with the External Keys API. When the parameter is set, data stored for the Workspace is encrypted with the referenced key. CMEK must be enabled for the organization before the field can be set. The field is write-once, so an attached key cannot be detached or replaced.

```json
{
  "name": "Production",
  "external_key_id": "<key configuration ID>"
}
```